A restaurant group's developer is designing a BigQuery table of orders. Each order has several dish names and one delivery address made of street and city, and he wonders how to describe a list and a nested record. The bigquery-api skill of the bigquery plugin (anthropics/claude-tag-plugins) gives the BigQuery schema field shape as `{"name","type","mode","description","fields":[...]}`, where `mode` is `NULLABLE`, `REQUIRED` or `REPEATED`.

An array is any type with `mode: "REPEATED"`. A struct is type `RECORD`, with its parts listed in nested `fields`. His two columns look like this:

```json
[
  {"name": "dishes", "type": "STRING", "mode": "REPEATED"},
  {"name": "address", "type": "RECORD", "mode": "NULLABLE",
   "fields": [
     {"name": "street", "type": "STRING"},
     {"name": "city", "type": "STRING"}
   ]}
]
```

So the list of dishes needs only a mode, while the address needs the `RECORD` type.